**Meeting Pre-Join Readiness Gate**

"Meeting Pre-Join Readiness Gate" is the first scenario in the `probe-sdk` skill of the partner-built Zoom plugin for Claude, kept in Anthropic's knowledge-work-plugins GitHub repository. An app following it runs Zoom Probe SDK diagnostics before it shows the Meeting SDK join button. The result decides what happens next. Severe failures, namely no media permissions or a fatal network score, block the join. Recoverable failures lead instead to guidance for the user and a path to retry.